**`settings.read hook skipped` and `settings.read bypassed by cc-plugin-sec-default`**

These two Claude Code debug log lines explain why a key returned by a mod's `settings.read` hook had no effect. `settings.read hook skipped`, appearing after your mod's name, means the hook failed, so fix the error the line reports. `settings.read bypassed by cc-plugin-sec-default`, on a line that names your mod ahead of it, means the built-in guard skipped the hook. For that case, ask your organization's administrator to install the mod as one of the organization's mods.